A team lead who runs Claude Code with subagents has two questions before recommending a confirmation add-on to his group. Will it pause when Claude edits a file? And what happens when two dangerous commands arrive close together?

For the Blast Radius mod, the first answer is no. It watches only the Bash tool, the one Claude uses for shell commands. File edits and other tools aren't held, so a change to a source file gets no Proceed or Cancel prompt from this mod.

On the second question, Blast Radius holds one command at a time. Suppose `rm -rf build` is waiting and a subagent calls `git reset --hard`. The second risky call waits until the first is answered. The lead tells his group that an unanswered pane also delays the risky calls behind it.